Going through a list of target accounts, an enterprise seller spots three changes. One company has dropped a rival's product, another has swapped some of the tools it runs on, and a third shows a sudden jump in web activity. He has time to chase only one today.

According to the signals guide in the Common Room plugin's account-research skill, all three are 3rd-party intent signals. "Competitive product removed from stack" is a window of opportunity, rated very high priority. "Tech stack change" means the account may need new integrations. "Website activity spike" indicates an active research phase. The company that removed the competitor's product gets his attention first. For the second he can prepare to ask about integration needs, and he can treat the third as a company that is actively researching.